Hardcoded colors are ruled out for an MCP App, the interactive interface that appears inside a Claude conversation, since all of its views have to support light and dark themes alike. Each of the two modes should be checked in testing. The values that change with the theme on their own, and that the app should use instead of fixed colors, are the host's style tokens.